**Pieces for the input, one event for the result**

A stream handler for Claude's code execution tool needs to collect fragments for only one half of each call. What Claude sends to the sandbox arrives bit by bit as `partial_json` inside `input_json_delta` events. What the sandbox sends back needs no assembly, because the full result block is present at once. With `"stream": true` set on a Claude API request, the event that holds it is `content_block_start`:

```sse
event: content_block_start
data: {"type": "content_block_start", "index": 2, "content_block": {"type": "bash_code_execution_tool_result", "tool_use_id": "srvtoolu_xyz789", "content": {"type": "bash_code_execution_result", "stdout": "   A  B  C\n0  1  2  3\n1  4  5  6", "stderr": "", "return_code": 0, "content": []}}}
```